# Efficacy assessments in a generated trial protocol

Section 8 of a protocol drafted by the clinical-trial-protocol skill, from Anthropic's anthropics/healthcare repository, is titled Study Assessments and Procedures and has a length target of 800 lines. Its first subsection, 8.1 Efficacy Assessments, receives 100 of them, divided into 40 lines for the primary endpoint and 60 for the secondary endpoints.

The primary endpoint entry begins with the endpoint's name from Section 3 and a detailed account of how it is measured. The instrument or scale is given with its name, range and clinically meaningful difference. A validated scale also needs a validation reference and a description of its domains, whereas a clinical measurement needs its procedure described in detail. Timing refers to the Schedule of Activities. The entry names the assessor, who may be a trained investigator, a blinded assessor, a central reader or the participant through self-report. Standardization covers training requirements, quality control and, for devices, calibration. Data collection covers source documents and eCRF entry.

Secondary endpoints, of which the skill expects 2-5, are each described separately. The measurement procedure should be about as detailed as the primary one, and each entry states the validated instrument's name, version and scoring, the timing, the assessor and the quality control.

To help with instrument choice, the skill offers examples, to be used as appropriate for the indication. EQ-5D-5L, EORTC QLQ-C30 and SF-36 measure quality of life. Karnofsky, ECOG and Barthel Index are listed as functional assessments, and MMSE and MoCA as cognitive ones. Symptom scales are disease-specific. For imaging, RECIST v1.1 applies to solid tumors and Lugano to lymphoma.